**A toolset with no server behind it is unfinished**

Consider Go code that adds an MCP toolset to the tool list of a Claude API call but never says where the server is. That request lacks one of two required halves. The reverse mistake, a server entry with no toolset, is just as incomplete. For the beta MCP connector, `client.Beta.Messages.New` needs the server definition in `MCPServers` plus a `BetaMCPToolsetParam` in `Tools` that carries the matching name.

```go
// toolset half, in Tools
{OfMCPToolset: &anthropic.BetaMCPToolsetParam{MCPServerName: "my-server"}}

// server half, in MCPServers
{URL: "https://mcp.example.com/mcp", Name: "my-server"}
```